`claude_tag_user_id` is a grouping dimension on the cost endpoint of the Usage and Cost Analytics API. Grouping by it breaks Claude Tag channel spend (the cost of Claude's work in Slack channels) into one row per attributed Slack user, meaning the person Claude did the work for. An organization uses those rows to attribute spend to people or departments in showback and chargeback reports. The endpoint, `GET /v1/organizations/analytics/cost`, is in beta, and the Analytics API is available to organizations on a Claude Enterprise plan.